Filling a chat panel with the current session's messages in the Zoom Video SDK for Web requires the session's chat history. Every entry in that history carries `sender.name` and `message`, enough to print who wrote what. The chat example in the partner-built Zoom plugin for Claude retrieves it from the chat client with `chatClient.getHistory()`.

```javascript
const chatClient = client.getChatClient();
const history = chatClient.getHistory();
history.forEach(msg => console.log(msg.sender.name, msg.message));
```